**Two older request habits to drop for Claude Sonnet 5.6**

Writing the opening of the model's answer yourself, and tuning how the model samples its output, are both habits that cause errors on Claude Sonnet 5.6. Messages API code coming from Claude Sonnet 4.5, Sonnet 4, or Haiku 4.5 has both to fix. Code coming from Claude Sonnet 4.6 has only the second on its checklist. The first habit is the assistant prefill, which must be replaced. The second is the use of sampling parameters like `temperature`, which must be removed.